**Q: Setting up a fresh Go module for a small Claude-powered CLI. I typed `go get github.com/anthropics/anthropic-sdk-go` from memory. Is that the full path?**

It is missing the ending. The install command for the Claude API Go SDK finishes with `/v2`:

```bash
go get github.com/anthropics/anthropic-sdk-go/v2
```

The same path, suffix included, is what your source files import to get the `anthropic` package:

```go
import "github.com/anthropics/anthropic-sdk-go/v2"
```

Keep the two strings identical. The organization segment is `anthropics` with a trailing "s", the repository is `anthropic-sdk-go`, and `v2` comes last. After that one command, your CLI can create a client with `anthropic.NewClient()` and start calling the Claude API.